The `message_start` event opens a streamed Claude Messages API response with a message object that has no content yet. In Anthropic's web search example on Claude Opus 5.6, the event data was:

```json
{"type":"message_start","message":{"id":"msg_01G...","type":"message","role":"assistant","model":"claude-opus-5-6","content":[],"stop_reason":null,"stop_sequence":null,"usage":{"input_tokens":2679,"cache_creation_input_tokens":0,"cache_read_input_tokens":0,"output_tokens":3}}}
```

The role is `assistant`, the model is named, `content` is an empty array, and both stop fields are `null`. Its counts of 2679 input and 3 output tokens were early figures: the later `message_delta` event reported 10682 and 510.